**I've put my own proxy between the Claude apps gateway and our model provider, and the proxy expects a fixed header on each request. Can the gateway send one?**

It can, starting with Claude Code 2.1.277. That release added a `headers:` map to Claude apps gateway upstreams, and its purpose is to send static headers to a proxy that you run in front of a provider. The map is optional, so an upstream does not have to include it. The headers it sends are static, which suits a proxy like yours that looks for the same fixed header every time.